A school district's data coordinator wrote a memo saying that a new tutoring program raised reading scores and should expand to every school. The figures are accurate, but she isn't sure the memo's wording is earned.

The validate-data skill in Anthropic's Data Analyst plugin evaluates the narrative and conclusions of an analysis as well as its numbers. It has Claude review five points: whether conclusions are supported by the data shown, whether alternative explanations are acknowledged, whether uncertainty is communicated appropriately, whether recommendations follow logically from the findings, and whether the level of confidence matches the strength of the evidence.

For her memo, that means asking if the score data supports the claim, if other causes are mentioned, and if district-wide expansion follows from what was found. She runs `/validate-data` on the memo, and this review is the sixth of eight workflow steps.